**Code walkthrough: indexing workflow threads from the primary stream in TypeScript**

A workflow run in Claude Managed Agents (beta) executes a program the agent wrote, and each agent it runs gets a session thread. This function takes events from the primary stream, already parsed from JSON, and tracks each run thread's latest lifecycle event.

```typescript
const runOf = new Map<string, string>();  // thread -> run
const latest = new Map<string, string>(); // thread -> event type

function track(event: any) {
  switch (event.type) {
    case "session.thread_created":
      if (event.workflow_run_id === null) return;
      runOf.set(event.session_thread_id, event.workflow_run_id);
      latest.set(event.session_thread_id, event.type);
      break;
    case "session.thread_status_running":
    case "session.thread_status_idle":
    case "session.thread_status_terminated":
      if (runOf.has(event.session_thread_id)) {
        latest.set(event.session_thread_id, event.type);
      }
  }
}
```

The `null` check skips threads outside any run. The thread itself carries `workflow_run_id` too (`workflowRunId` in Java, `workflowRunID` in PHP, `WorkflowRunID` in C# and Go). Both maps use `session_thread_id` as the key because threads of one run can have the same `agent_name`.

The four cases are the thread lifecycle events that also reach the primary stream. Message events stay on each thread's own stream; list, read, or stream the thread like any child thread to see them. Thread webhooks are sent as for any child thread.

Two jobs belong elsewhere. Tool calls from run threads are answered from the primary stream, by tools that should be safe to call twice, since a run can create several threads for one piece of work. A `session.error` goes to the failing thread's stream when the model, an MCP server, credentials, billing, or another dependency fails. It doesn't end the run by itself; `program_error` results when a thread fails and the workflow lets that end the run.